Setup screens all look complete, but Kofi, a systems administrator at a furniture retailer, wants proof that Claude in Slack can really act in the company's tools, and under the right name, before he tells the pilot group to start.

The last item on the day-one checklist for Claude Tag, Claude working in Slack channels, is one test task. Kofi asks Claude Tag to file a ticket or create a draft document in a connected tool, for example: "File a ticket titled 'Setup test' in our tracker."

He then opens that tool's own audit log and confirms that the action appears under Claude Tag's account, the one created for it when the tool was connected. The tool's log is the right place to look, because the Claude Tag Activity page does not log every task.